A Safety Case, in Claude Platform's Enterprise Frontier Safeguards (beta), is a request from Anthropic that your team investigate a set of messages. It has three steps. Anthropic writes the Safety Case as a JSON file to your Case bucket, along with a Transcript file for every message of which it holds a copy. Your team investigates and puts a response file in that same bucket. Anthropic then closes the case. The Case bucket is the one you select under **Safety Case and Transcript storage**. Anthropic can also write Safety Notices about your Safety Cases.